In the `/claude-api latency-optimize` workflow, timing runs are the billed part. Measuring whether a change shortens the wait means sending requests to the Claude API, and those requests spend real money. The rest of the early work is unbilled: reading code and logs, profiling where the time goes, listing options and drafting diffs. For this reason a bare invocation ends by stating the expected cost of timing the proposed changes and asking for approval before anything is run.